After setting up Workload Identity Federation for an Azure managed identity, test it from the Azure resource itself. This Anthropic Python SDK code, written for a VM, fetches a Microsoft Entra token and lets the SDK exchange it. Success is a `200` from `POST /v1/oauth/token` containing `expires_in` (seconds) and an `access_token` that starts with `sk-ant-oat01-`. Replace `<APP_ID>` with the client ID of the app registration representing the Claude API audience.

```python
import os

import anthropic
import requests
from anthropic import WorkloadIdentityCredentials


def fetch_entra_token() -> str:
    response = requests.get(
        "http://169.254.169.254/metadata/identity/oauth2/token",
        headers={"Metadata": "true"},
        params={"api-version": "2018-02-01", "resource": "api://<APP_ID>"},
        timeout=5,
    )
    response.raise_for_status()
    return response.json()["access_token"]


client = anthropic.Anthropic(
    credentials=WorkloadIdentityCredentials(
        identity_token_provider=fetch_entra_token,
        federation_rule_id=os.environ["ANTHROPIC_FEDERATION_RULE_ID"],
        organization_id=os.environ["ANTHROPIC_ORGANIZATION_ID"],
        service_account_id=os.environ["ANTHROPIC_SERVICE_ACCOUNT_ID"],
        workspace_id=os.environ.get("ANTHROPIC_WORKSPACE_ID"),
    ),
)

message = client.messages.create(
    model="claude-opus-5-6",
    max_tokens=1024,
    messages=[{"role": "user", "content": "Hello from Azure"}],
)
```